**Zoom Video SDK init is failing in Flutter. I set the domain to `zoom.us`. Is that the right value?**

That value is correct. The Flutter troubleshooting guide in the Zoom plugin for Claude tells developers with initialization failures to confirm that `InitConfig` uses this setting:

```
domain: "zoom.us"
```

Since the domain is already right in your case, the next step is to capture the error itself. The guide says to catch the `PlatformException` that comes from `initSdk` and to log three of its fields: `code`, `message` and `details`. It also lists runtime permissions as something to request before initializing or joining.